Routing a conversation to Claude Sonnet 5 can produce a request shape that the model will not take if the history uses `tool_addition`, `tool_removal` or `clear_at`. Sonnet 5 is one example; on the Claude API the restriction holds for any model absent from the Mid-conversation system messages page. Those three features are unavailable there because the thing they accompany is unsupported: `role: "system"` messages placed in the middle of a conversation.